# Troubleshooting: gaps in a reconstructed Claude for M365 session

These entries apply when Claude for Excel, PowerPoint, Word, or Outlook sends traces to a custom OpenTelemetry collector, in a Claude Enterprise or a direct-provider deployment. In either mode, the span tree supplies an ordered record of two things: the prompt of each turn, carried on the root span `agent.query`, and those tool calls that have `agent.tool_execution` spans. Most apparent gaps come from expecting more than that.

**An `agent.query` span has an error status.** One cause is that the task pane was closed or reloaded before the turn finished. The add-in ends the open spans with an error status, and the root span usually still reaches the collector.

**Spans point to a parent that does not exist, and the turn has no prompt.** This is the less common result of the same interruption. Delivery on close is best effort. Some Office apps close the pane without notifying the add-in, and browsers cap the requests sent during closing at 64 KB in total. If `agent.query` is lost, its prompt is lost with it, and the turn's other spans reference a parent that never arrives.

**Claude's replies are nowhere in the data.** That is expected for collectors configured through the standard collector setup, where assistant response text is not included. A collector delivered by an administrator-managed settings document, such as the Claude for Government one, follows that document's content categories instead.

**The user remembers answering a multiple-choice question.** When Claude asks a clarifying question with answer choices, the record contains neither the question nor the option the user picked.